A new Claude Tag bundle, which holds things such as credentials and domain entries, applies nowhere until it is attached. Giving it to a Slack channel requires the channel's Claude Tag `id`, a value like `slch_011CZkZmRt4vNq8sHbYw2KdX` that the `slack_channels` lookup returns in `data`. Slack's own ID, like `C05HJKL6MNP`, serves that lookup and does not go in this body:

```json
{"type": "slack_channel", "slack_channel_id": "slch_011CZkZmRt4vNq8sHbYw2KdX"}
```

Send it to `POST https://api.anthropic.com/v1/organizations/claude_tag/bundles/{bundle_id}/targets`, an endpoint of the beta Claude Tag API for Claude Enterprise organizations.